Help with Laravel's conventions and best practices, delivered in real time while code is being written, is a benefit claimed in a Claude marketplace plugin listing. The listing credits it to Claude's direct access to the application's structure and capabilities, which comes from an MCP server run with `php artisan boost:mcp`. The plugin making this claim is the Laravel development toolkit called Laravel Boost.